During a recorded product demo, a developer at a podcast-hosting company left a terminal open, and a secret for the link between Claude and the episode-analytics servers was visible for several seconds. An admin goes looking for a button to cancel it and finds none.

The secret is the **Beta token** of a research preview MCP tunnel in Claude Enterprise, shown on the tunnel's page under **Organization settings > Tunnels** in claude.ai. A Beta token has no **Revoke** option. When it could be exposed, an Owner (the Owner or Primary Owner role) rotates it instead, and also contacts the organization's Anthropic account team.

Rotation has a cost: it disconnects the tunnel clients that use the token. If a Tunnels API key, cluster, host, or Owner's account could also be exposed, those cases need their own response as well.